**Before and after: behavior that changed in Claude Code 2.1.221 to 2.1.223**

This comparison lists Claude Code behaviors that differ between older versions and 2.1.223. Auto-compaction, mentioned in two rows, is what holds a session inside a context limit.

| Topic | Version | Before | After |
|---|---|---|---|
| `CLAUDE_CODE_DISABLE_1M_CONTEXT` | 2.1.223 | It covered a fixed list of models. | It holds all Claude models with a native 1M window to 200K through auto-compaction. |
| Unrecognized model IDs | 2.1.223 | Sessions could outgrow the assumed context window. | Auto-compact keeps them inside it. |
| Plugins installed from `/plugin` | 2.1.221 | `/reload-plugins` was always required. | They activate at once when safe. |
| Ultraplan | 2.1.222 | The feature existed. | It was removed. |

Two notes belong with the context rows. Claude Code prints a startup warning when auto-compaction isn't holding the session to 200K, and `CLAUDE_CODE_DISABLE_UNKNOWN_MODEL_WINDOW_ENFORCEMENT=1` brings back the old handling of unrecognized IDs.

Plugin tooling changed further in 2.1.221. A stale marketplace catalog is refreshed, and the install retried, before `/plugin install` declares a plugin not found. The value `"."` is valid as a `skills` path. Running `claude plugin validate` warns about marketplace or plugin names that Claude Desktop's managed marketplace sync would reject.

Review commands were consolidated in 2.1.223. Typing `/review` now runs `/code-review`, which examines the current diff or, as `/code-review <level> <pr#>`, a PR. The `/code-review ultra` form gives a deep cloud review. Omitting the effort level reuses the last one typed, and an explicit level such as `/code-review high` replaces it.